**Approving known tool calls ahead of time**

If you already know which calls an unattended Claude Code run needs, you can list them before it starts. That matters because in v2.1.302 or later, `claude -p` and Agent SDK runs without a permission mode begin in Manual mode and deny calls that need approval. The entries in such a list are called allow rules. With the Agent SDK, set the allowed-tools option. On the command line, add something like `--allowedTools "Bash(npm test)"` to the `claude -p` invocation.